`model-updater` / Orchestrator is the middle row in the three-tier isolation table of Earnings Reviewer, a managed-agent template in Anthropic's `anthropics/financial-services` repository. This tier does not touch untrusted documents such as transcripts and press releases. It works with four tools, `Read`, `Grep`, `Glob` and `Agent`, and it has two connectors, FactSet and Daloopa, both of which are read-only.